**What `user.id` means in Claude Code telemetry**

`user.id` is one of the standard attributes on Claude Code's OpenTelemetry events. In general it is an installation-scoped identifier, so it refers to an installation of Claude Code. One exception exists: in sessions signed in to a Claude apps gateway through `/login`, `user.id` holds the identity provider (IdP) subject taken from the token that the gateway issued.